At a 3D-printing shop, an agent can request that a job be queued on a printer, and the shop's own Ruby code does the queuing. The first version starts the print the moment a request shows up, then sends back a reply for every request it sees.

In Claude Managed Agents, a request for a tool that the developer's code runs is a custom tool call, delivered as an `agent.custom_tool_use` event on the stream that the Anthropic Ruby SDK opens with `client.beta.sessions.events.stream_events(session.id)`. The first thing to read on that event is `evaluated_permission`. A value of `ask` means the call has to be confirmed before the tool runs, so the printer waits. A value of `deny` means the shop's code does not run the tool and does not send an answer of any kind for that call. Only a permitted call goes on to the printer and gets a `user.custom_tool_result` reply.